`callTool(name, input)` and `approvedByUser(name, input)` are example names for the two functions that a developer writes for a hand-written custom tool loop in Claude Managed Agents (TypeScript SDK, `client.beta` namespace). A custom tool is one that the client runs itself. `callTool` executes the tool, and its return value becomes the result text. `approvedByUser` obtains the decision on a call that needs approval. Each receives the `name` and `input` of the `agent.custom_tool_use` event that announced the call:

```typescript
const approved = await approvedByUser(event.name, event.input);
// run the tool only when the call is allowed or approved
const text = await callTool(event.name, event.input);
```